**Stripped web search from my captures, now every request reports `tool_set_changed`. Why?**

The removal created those breaks. On Claude API models with preserved thinking, such as Claude Fable 5.1, each thinking block's `signature` records the set of `tools` along with the system prompt and earlier messages. The tool set is part of what the check compares, so removing a tool from the capture turns every request into a `tool_set_changed` break. The run then measures your edit and is invalid as a test of the harness.

Restore the original tool list and replay again. If the goal was to stop tool calls, set `tool_choice` to `none`. That parameter is outside the compared prefix, so it blocks calls without disturbing the check.